**What actually changed about beta user profiles in PHP SDK 1.18.0? I'm trying to tell how far it is from the non-beta version now.**

In version 1.18.0 (2026-12-07) of the Anthropic PHP SDK (anthropic-sdk-php), the beta user profiles resource stopped sending a beta value by default. Its fields became the same as those of the generally available resource, with `policy_attestations` on top, and it kept its enrollment URL method. The additions were `policy_attestations`, eligibility list methods (list, retrieve and download), `programs`, `enforcement_status`, `enforcement_actions`, and a filter on enforcement status when listing profiles. Working with `policy_attestations` required passing the beta value `platform-efs-attestation-2026-11-05`. Some older fields, such as `trust_grants`, were removed in the same release.